Eleven kinds of clause are reviewed one by one when Claude works through an agreement's IP terms. Four concern ownership: assignment or work-for-hire, ownership of deliverables, improvements and derivatives, and background versus foreground IP. The other seven are license grants, IP warranties, IP indemnities, the moral rights waiver, open source representations, trademark use, and confidentiality or trade secrets. The list defines the clause-by-clause review, Step 3 of `ip-clause-review`, a skill in the `ip-legal` plugin of Anthropic's claude-for-legal repository.